What happens after Claude Fable 5.2 refuses a request that was sent with no fallback settings? The request just stops, since the Claude API applies refusal fallbacks only to callers who ask for them. For that reason the recommended default for new `claude-fable-5-2` code, Java included, is to opt in. Opting in on the server side has three parts: use the beta messages call (`client.beta().messages()` in the Claude Java SDK), send the beta header `server-side-fallback-2026-07-01`, and include the parameter named `fallbacks`.